Consider a chat application on the Claude API in which a user shares a photo in the first message and then asks eight follow-up questions. Every follow-up request contains the whole conversation so far. If the photo was embedded in the request as encoded data, all of its bytes are transmitted again each time. Agentic workflows show the same pattern, and a growing history can make requests significantly bigger and slower. The cause is the use of the `base64` image source type in a history that is resent on each turn.